Devon never typed an API key on this laptop, yet inside one old repository Claude Code reports `Invalid API key · Fix external API key`. In other folders it works normally.

A likely culprit is the project's `.env` file. Tools like direnv, dotenv shell plugins, and IDE terminals can load a stale key from that file without the user setting it explicitly. Devon can see what was loaded by listing the variables in the same shell where he launches Claude Code:

```bash
env | grep ANTHROPIC
```

The PowerShell equivalent is:

```powershell
Get-ChildItem Env:ANTHROPIC*
```

If an old `ANTHROPIC_API_KEY` shows up, he has found the credential to fix. He can unset it and run `/login` to use subscription authentication, then run `/status` to confirm which credential source Claude Code is using.